Six headings organize a data-domain reference file built with Anthropic's Data Analyst plugin. Quick Reference comes first, followed by Key Tables, Key Metrics, Sample Queries and Common Gotchas, and Related Dashboards closes the file if applicable. An author fills each part by replacing placeholders in square brackets, for example `[METRIC_1]` or `[GOTCHA_1]`. This Markdown skeleton is the Domain Reference File Template, found in the plugin's data-context-extractor skill.